**Connect workload: three steps and one selector to watch**

**Connect workload** is the button on the Claude Console's Workload identity page (`platform.claude.com/keys/workload-identity`) that starts a setup wizard. Choosing the **Microsoft Entra** tile for an Azure Kubernetes Service (AKS) workload leads through issuer registration, service account creation and federation rule creation. The **Token issuer** selector opens on v1, a default meant for tenants whose existing registrations emit v1.0 tokens. A setup that uses v2.0 tokens has to change it to **v2.0 (login.microsoftonline.com)**.